Drafting a patent application, answering office actions during prosecution, charting claims for litigation and mapping a portfolio against the competitive landscape are different stages of a patent's life. One company that builds AI for all of these stages is Solve Intelligence. Anthropic profiles it as a Claude Platform customer, listing its industry as legal, its size as medium and its location as North America.